A teacher named Osei has written one prompt for comparing two student essays, and he keeps copying it and pasting new essays into the middle by hand. He wants to mark the spots that change and check that the wording holds up for any pair.

The Claude Cookbook notebook "Generate synthetic test data for your prompt template" (August 16, 2024) calls those spots "variables". A variable is a placeholder in a prompt template, written in double curly braces:

```
Here's some things I want you to analyze:

{{thing1}}

{{thing2}}

These things are [description of things]. Please read them carefully and [do some task].
```

Here `thing1` and `thing2` are the variables. The goal is a prompt that behaves well for many different possible values of them. Osei could name his `{{essay1}}` and `{{essay2}}`, and the notebook's Python helpers would extract both names.